An administrator of Claude for M365 on Amazon Bedrock, Google Cloud Vertex AI, Microsoft Foundry, or a gateway can enter OTLP collector keys such as `otlp_endpoint` manually in two places: the taskpane URL of the custom manifest, or the JSON that a bootstrap endpoint returns. The bootstrap value wins over the manifest parameter. For these direct-provider deployments of the Excel, PowerPoint, Word, and Outlook add-ins, the keys can instead be written automatically by the setup plugin `claude-for-msft-365-install`.